**Q: Ecosystem test for the Anthropic TypeScript SDK failed with a 4xx error, and the message starts with `mock:`. Meaning?**

The SDK built a request incorrectly. The ecosystem tests install the packed `@anthropic-ai/sdk` into small projects and run them against a local mock server, `mock-server.mjs`, whose address reaches each step through `ANTHROPIC_BASE_URL`. When that server receives a request the SDK built incorrectly, it answers with a 4xx status and a message that begins with `mock:`.

Because of this, the test fails at the call that sent the bad request, so that call is the one to examine.